Installing dependencies is the first step of Kwame's task, and Claude Code gets stopped when it reaches his company's internal package registry. The notice shows a broad policy name in brackets. He has been running the install by hand in a second terminal as a workaround.

Kwame is in auto mode, where a classifier checks tool calls in place of routine permission prompts. By default that classifier trusts only the working directory and the current repo's configured remotes, so it doesn't know his registry is trusted. The place to tell it is `autoMode.environment`, part of the `autoMode` settings block that describes the repos, buckets and domains an organization trusts.

He confirms the blocked call is what he intended, then adds the registry to `autoMode.environment`, which he can do from the **Auto mode** tab of the `/permissions` dialog. Afterward he asks Claude to retry so the call is checked again.